# Troubleshooting guide: symptoms tied to Claude Code 2.1.259 and 2.1.260

**If `npm run build` is denied and a `Read(./**/build/**)` deny rule exists,** check whether Claude Code is at 2.1.259. That release applied `Read()` deny rules to Bash arguments, which blocked this command in every mode and made `cd … && grep` prompt even in auto mode. Version 2.1.260 reverted the change.

**If an MCP server loads after an upgrade although the allowlist used to filter it out,** see whether it is a literal `managed-mcp.json` server. From 2.1.259, `allowedMcpServers` governs only servers that users add. Use `deniedMcpServers` to keep the server off.

**If `--chrome`, `/chrome` and the browser tools are unavailable,** ask whether an admin has turned off the organization's Claude in Chrome setting. Claude Code follows that setting as of 2.1.260.

**If the prompt cache is missing,** look at `/cost` or the status line's `prompt_cache` field. Since 2.1.260 they give a likely cause, for example changed tool definitions, a changed system prompt, or idling past the TTL (time to live). On Claude Fable 5.1, changing effort mid-session with `/effort` no longer invalidates the cache.

**If an identity provider returns an id_token on refresh only when asked for `openid` again,** use `oidc.scope_on_refresh`, which 2.1.260 added to the Claude apps gateway.

**If the gateway runs on Amazon Bedrock,** grant `bedrock:CountTokens`. From 2.1.260 it counts input tokens for an aborted request with AWS's free CountTokens API instead of a one-token request.